While tidying a config file for a bike-rental agent, a developer renames the fleet-tracking tool server from `tracker` to `fleet`. The old label still appears in a second place, and she isn't sure whether it matters.

It does. In Claude Managed Agents (beta), an MCP server is declared in the `mcp_servers` array, and its tools are configured in an `mcp_toolset` entry. The entry's `mcp_server_name` must match the `name` of a server in `mcp_servers`. In the Python SDK:

```python
agent = client.beta.agents.create(
    name="Fleet Assistant",
    model="claude-opus-5-6",
    mcp_servers=[
        {"type": "url", "name": "fleet", "url": "https://mcp.example.com/fleet"},
    ],
    tools=[
        {
            "type": "mcp_toolset",
            "mcp_server_name": "fleet",
            "default_config": {
                "permission_policy": {"type": "always_ask"},
            },
        },
    ],
)
```

Both places now read `fleet`, so the `always_ask` permission policy, which makes each call wait for approval, applies to that server's tools.